Starting an audit log export and fetching the resulting file are separate events in the compliance activity feed that the Claude API serves at GET `/v1/compliance/activities`. Initiating the export produces an activity that can state the covered range in `from_date` and `to_date`, both of which are optional; its type is `audit_log_export_started`. Accessing or downloading the file by its signed URL produces a different activity, with the type `audit_log_export_accessed`.